A solo practitioner sees a data connection listed in his settings file, yet the status report shows a white circle beside it instead of a check mark. He wants to know whether something is broken.

The `cold-start-interview` skill of the `regulatory-legal` plugin (anthropics/claude-for-legal) sets strict rules for these marks when Claude probes integrations. A ✓ is reported only if an MCP tool call to the connector actually succeeded. A connector that is configured but untested is marked ⚪, along with a one-line how-to for confirming it.

The skill says never to report ✓ from `.mcp.json` declarations alone, because doing so "misleads users into thinking something is wired up when it isn't." His ⚪ means the connector is configured but has not been tested, and the how-to line beside it tells him how to confirm it.